A front-end developer at a property management firm is sketching the screen where staff work with an agent: a chat box, a stop button, approve and deny buttons. He expects to wire each control to a different URL.

For Managed Agents sessions on Amazon Bedrock (beta), all of them use one endpoint, Send Events: `POST /anthropic/v1/sessions/{session_id}/events`. Its `events` array accepts six kinds of event:

1. A user message, for the chat box.
2. A user interrupt, which pauses the agent, for the stop button.
3. A tool confirmation, which confirms or denies a tool execution request.
4. A custom tool result, which returns what a custom tool produced.
5. A system message, which adds privileged context on models that accept mid-conversation system messages.
6. An MCP elicitation response, which answers an `agent.mcp_elicitation` event and can share a request only with other such responses and interrupts.